**Q: Giving a talk from a Claude Slides deck tomorrow, no mouse. What keys start and run the show?**

To start, press Tab until you reach "Present" in the Claude Slides toolbar, press Return to open its menu, and press Return on "Present."

During the presentation:

- The Right arrow, Down arrow, Page Down, or Space advances to the next slide.
- The Left arrow, Up arrow, or Page Up goes back one slide.
- Home goes to the first slide, and End goes to the last.
- The keys 1 to 9 jump to that slide, if the deck has that many.
- F turns full screen on or off.
- Escape ends the presentation, and focus returns to "Present."